**Q: As far as I know, recovering from a Claude refusal means writing my own retry loop to another model. Does the platform offer anything built in?**

It does. Claude Platform documents two ways of falling back, meaning letting another model take over a refused request.

Server-side fallback uses the `fallbacks` field in the request. Its reference is split into one page on requests and one on responses.

Client-side fallback uses middleware in the SDKs. Its reference covers the middleware's names and options in each SDK, its retry rules, and its differences by language.

To keep them straight, look at where you configure each one: a request field for server-side fallback, and SDK middleware for client-side fallback.